# Agent Approval Check: What It Gates and How It Decides

Agent Approval Check is a GitHub Action in the `agent-approval-check` directory of the anthropics/claude-code-action repository. It requires a set number of human approvals on any pull request (PR) that contains commits authored by an AI agent, meaning Claude, Claude Code, or any bot identity the repository configures. PRs with no agent activity are unaffected. According to the action's README, Anthropic runs this same gate internally on every agent-authored PR.

A run begins with detection. When a PR is opened, pushed to or commented on, the action scans its commits, author and reviews for the configured agent identities. A committer email, a bot login or an `APPROVED` review from a bot each counts as a match. With no match, the action posts `success: No agent activity` and goes no further.

Counting follows when an agent is found. The action tallies distinct humans, using the latest `APPROVED` review per login plus any `/approve <head-sha>` comment whose SHA equals the PR's current head commit. Each person's write access is verified individually through the collaborators permission API, and people without it are left out. Agent logins and excluded-bot logins never count.

The result is reported in two places. A commit status named `agent-approval-check` reads `success` once the count reaches the `required_approvals` input and `pending` until then, while a sticky PR comment explains what is still needed. Once that status is marked as a required status check on a protected branch, GitHub refuses to merge until it is green.

Failures block the PR. Any unhandled error makes the action exit non-zero, which leaves the required status non-success. A PR with more than 100 commits is treated as agent-authored, because the full commit list can't be verified.